Claude Tag mentions of people outside a Slack channel are delivered the same way as any app-posted message, so the outcome depends on the channel type. In a public channel, the mentioned person is notified in their Activity view even though they haven't joined. In a private channel, no notification reaches them, and they can't see the message until someone invites them.